**Q: What do I lose, model-wise, if I take my SDK computer toolset agent from the Claude API to Amazon Bedrock?**

Four models drop out: Claude Fable 5.2, Claude Mythos 5.2, Claude Opus 5.6 and Claude Sonnet 5.6. The Claude API lists 14 models for the beta browser and computer use SDK toolsets, the Python and TypeScript classes through which Claude controls a browser or desktop, and Amazon Bedrock lists the other 10 through the Messages API. Those are Claude Fable 5.1 and Claude Fable 5, Claude Mythos 5.1 and Claude Mythos 5, Claude Opus 5.5, Claude Opus 5 and Claude Opus 4.8, Claude Sonnet 5.5 and Claude Sonnet 5, and Claude Haiku 5.5. An agent on one of the four missing models needs a different model for Bedrock.